After pushing a quote-building folder to Claude from the Claude Console, a developer at an elevator maintenance company waits for a security verdict before wiring it into the technicians' app. None arrives, and none will. The folder is a custom Agent Skill, and anything uploaded through the Skills API (`/v1/skills`), whether by an API call or from the Console, is not scanned for malicious content. Claude Enterprise's automated scanning serves claude.ai and Claude Cowork, not the Claude API.

For this API deployment she depends on two safeguards: the manual review checklist and version pinning. The checklist has a person read `SKILL.md` and every bundled file, run scripts in a sandbox, and look for adversarial instructions, network calls, hardcoded credentials and exfiltration patterns. The reviewer also lists the tools the Skill tells Claude to run and confirms that external URLs point to expected domains.